Members of a running-coach app talk training for a while, then ask Claude Opus 5.6 to fit workouts around their week. The app's workaround inserts the calendar server's toolset into `tools` at that moment, which invalidates the prompt cache for the whole conversation because `tools` comes first in the cached prefix.

The Messages API has a beta route that leaves `tools` untouched. Put the MCP server's connection details in `mcp_servers` as usual, then append a system message with a `tool_addition` block whose `definition` is an `mcp_toolset` naming the server:

```json
{
  "role": "system",
  "content": [
    {
      "type": "tool_addition",
      "tool": {
        "type": "tool_definition",
        "definition": { "type": "mcp_toolset", "mcp_server_name": "calendar" }
      }
    }
  ]
}
```

Send the beta headers `inline-tools-2026-09-15` and one `mcp-client` header that the platform accepts (`mcp-client-2026-09-15` or `mcp-client-2026-11-21`). These requests use the MCP connector, so its data retention terms continue to apply.